`break loop` exits the whole event iteration in a TypeScript client for Claude Managed Agents (beta). It targets the `loop:` label on `for await`, whereas an unlabeled `break` in `switch (event.type)` ends just the switch. The stream is awaited first, and events are then sent in an object with an `events` array:

```typescript
const stream = await client.beta.sessions.events.stream(session.id);
await client.beta.sessions.events.send(session.id, {
  events: [{ type: "user.message", content: [{ type: "text", text: task }] }],
});
loop: for await (const event of stream) {
  switch (event.type) {
    case "session.status_terminated":
      break loop;
  }
}
```